A translation agency created its Anthropic organization in the Verification Portal and runs an internal Claude glossary tool with added safeguards. A hospital contract has since arrived, and the developer finds that the organization can't turn on HIPAA readiness.

The cause is the no-PHI record tied to Enterprise Frontier Safeguards (EFS), in beta on Claude Platform. In the Verification Portal, a customer confirms which organizations don't process protected health information (PHI), and creating or linking an organization there usually includes that confirmation. Anthropic keeps a record of it, and an organization with the record can't turn on HIPAA readiness.

Only Anthropic support can remove the record. Removal can end the organization's access to EFS and make its API requests fail, which would put the glossary tool at risk. The hospital work belongs in an organization that doesn't get EFS.